**`node server.mjs`: starting the dice-rolling MCP server**

`node server.mjs`, run from the `mcp-quickstart` folder, starts the quickstart MCP server, a one-file JavaScript program that offers Claude a `roll_dice` tool. It requires Node.js 18 or later. On success it prints its address and keeps running, so leave that terminal open and type further commands in a second one.

```bash
node server.mjs
```

```text
quickstart-server listening on http://localhost:3000/mcp
```

The message `failed to listen on 3000` means another program already holds the port. Stop that program, then run the command again.